Saving one raw video frame from a Zoom meeting takes three consecutive writes: one of `width * height` bytes, then two of `(width/2) * (height/2)` bytes. This is the contiguous Y, U, V plane layout of YUV420 (I420), as used by the recording bot in the Zoom plugin's guide to Meeting SDK Linux scenarios. The frame object supplies its size through `GetStreamWidth()` and `GetStreamHeight()`, and the larger write uses `GetYBuffer()` while the two smaller ones use `GetUBuffer()` and then `GetVBuffer()`:

```cpp
videoFile.write(data->GetYBuffer(), width * height);
videoFile.write(data->GetUBuffer(), (width/2) * (height/2));
videoFile.write(data->GetVBuffer(), (width/2) * (height/2));
```